**When every rule for an issuer rejects token exchange**

Token exchange is refused by every workload identity federation rule tied to a given OIDC issuer once that issuer has been archived on the Claude API. The effect is not limited to one rule: it covers all rules referencing the issuer. To check for this state, read the `FederationIssuer` object and see whether a timestamp, rather than null, appears in its `archived_at` field.